**A small file from node_modules won't attach**

Ingrid found a bug in a JavaScript dependency and asked Claude Code, connected to Chrome, to attach the offending file from `node_modules` to an issue form. Claude refused. The file was far below the 10 MB total limit for a single upload, and her permission rules allowed reading it.

The likely cause is hard links. A file with multiple hard links has more than one name on disk pointing at the same data, which is common inside package-manager stores like `node_modules`. When uploading to web pages through Claude Code's Chrome integration, Claude refuses such files.

The workaround is to copy the file and upload the copy. Ingrid copies it into an ordinary project folder and asks:

```text
Open the bug tracker at bugs.example.com, create a new issue,
and attach tmp/parser-copy.js to it
```